Creating a memory at an occupied path fails in a Claude Managed Agents memory store, the public beta feature that persists text documents across sessions. In the Python SDK, `client.beta.memory_stores.memories.create(store.id, path=..., content=...)` makes a new memory at the path given. When another memory is already there, the response is a `409`. Its error type is `memory_path_conflict_error`, and it identifies the existing memory through the `conflicting_memory_id` field, so the caller learns which memory is in the way.